Managing budgets, keywords, audiences and promotions for Pinterest Ads, and pulling reports, are tasks that a user can handle in Claude through a marketplace plugin. By the listing's account, each change stays pending until the user gives approval. These management and reporting functions belong to Markifact's Pinterest Ads MCP, which is used by the plugin named Pinterest Ads by Markifact.